**Getting rid of a pending organization invite**

An organization invite that is still pending can be deleted through the Claude API. The operation for this job is named Delete Invite, and it belongs to the beta group of organization endpoints in the Claude API reference. A request uses the HTTP method DELETE with the invite's ID at the end of the path: `DELETE /v1/organizations/invites/{invite_id}`.